Three pieces of information go into changing a Claude Managed Agents agent from Java: which agent it is, which version it is currently at, and what should be different. The ID is passed first, and the other two are packed into a params object. Below, `agent` is the object returned when the agent was created, and the system prompt is the field being changed:

```java
client.beta().agents().update(agent.id(), AgentUpdateParams.builder()
    .version(agent.version())
    .system("You are a helpful coding agent. Always write tests.")
    .build());
```

The method is `client.beta().agents().update` in the Java SDK's beta namespace, and `AgentUpdateParams` comes from the package `com.anthropic.models.beta.agents`.